`Missing required scopes` begins the message of a Claude Compliance API scope error (403, type `permission_error`). One verbatim example is:

```text
Missing required scopes. Got: ['read:compliance_user_data'] Needed one of: ['read:compliance_activities', 'read:org_audit']
```

The bracketed list after `Got:` names the scopes that the key carries, and the second list names the scopes that the endpoint accepts. Comparing the two reveals the mismatch, so a developer does not have to open claude.ai or the Claude Console to check the key.